An operations dashboard at a retail chain shows Claude organization events, but after a busy weekend it lags further and further behind. The poller makes one request per run, saves its position, and reports itself up to date.

The cause is how `before_id` paging works on the Compliance API Activity Feed (`GET /v1/compliance/activities`). The page returned sits right next to the cursor that was passed, and successive pages move forward toward the present. A response with `has_more: true` therefore leaves out the newest events: those between that response's `first_id` and now. They stay unread until the loop finishes or the job runs again.

To fix the poller, pass each page's non-null `first_id` as the next `before_id` and keep requesting while `has_more` is `true`. Persist the cursor only after `has_more` comes back `false`, and report the dashboard as caught up only then.